**Q: I thought Claude skills were text only. Can one actually run code, and does it have to be Python?**

A custom skill can carry scripts, and Claude runs them while following the skill. Python isn't required: any language works if it's available where the skill runs. In Claude Code, that means whatever is installed on your machine. In chat on claude.ai, it means what the code-execution environment provides.

Scripts belong in a `scripts/` folder inside the skill's own folder, alongside `SKILL.md`. For a skill in a plugin, the layout is:

```text
my-plugin/
└── skills/
    └── render-chart/
        ├── SKILL.md
        └── scripts/
            └── render.py
```

In Claude Code, running a script needs your permission. Keep credentials out of scripts, since anyone you share the skill with gets its files.